During code review at a travel-booking company, a teammate notices an admin credential pasted into a reporting script. The author shrugs: it only reads course progress.

The credential is an Enterprise Admin API key with the `read:academy` scope, used to list Claude Academy enrollments, the records of which member took which of Anthropic's Claude courses. Whoever holds it can read members' email addresses and course records, so it belongs in a secrets manager. The script can then receive it through the `ANTHROPIC_API_KEY` environment variable, as Anthropic's samples do. In the Python SDK, the source file holds no key:

```python
import anthropic

client = anthropic.Anthropic()  # reads ANTHROPIC_API_KEY

enrollments = client.organization.academy.enrollments.list(
    order_by="updated_at", order="asc", limit=1000
)
```

The endpoint works for Claude Enterprise organizations, other than those with HIPAA readiness enabled.